**Treating every refusal as an ordinary refusal**

A forum moderation assistant written in Python routes responses by `stop_reason`: `"compaction"` goes to the rollover code and `"refusal"` goes to a generic handler. Occasionally a long conversation lands in the generic handler with nothing to show the moderator.

The assistant uses threshold compaction (beta `compact-2026-01-12`) on a message thread (beta `message-threads-2026-08-12`). At the trigger the Claude API stops even if it writes no summary. The `compaction` block then has `content` of `null`, and `stop_reason` is `"compaction"`, or `"refusal"` when safeguards blocked the summary. Testing `stop_reason` alone therefore misses cases, so the router looks for the block first:

```python
block = next((b for b in response.content if b.type == "compaction"), None)
if block is not None and block.content is None:
    print("No summary:", response.stop_reason)
```

In the no-summary case, the API stored nothing from the request that reached the trigger.